Rafael copies a working sandbox configuration from his Mac to a Windows machine, picks the container-based option, and finds the configuration rejected.

The experimental MXC backend of the Anthropic Sandbox Runtime (srt) refuses three settings with `backend_unsupported`, because MXC cannot express them with the meaning they have elsewhere.

The first is `network.tlsTerminate`, so credential masking of request headers is unavailable. The second is `network.allowLocalBinding: true`, at the session level or per command, since nothing outside the container can connect in. The third is `filesystem.disabled` at the session level: MXC is allow-list in both directions, and the nearest request would restrict rather than lift restrictions. Used per command, `filesystem.disabled` keeps the session's policy, as on srt-win, the default Windows backend.

Rafael checks his configuration for these three and either removes them or chooses `'srt-win'` himself.